In a family-history app, a user types "also check the 1901 ship lists" while the agent searches old records. The interface shows a typing indicator until a reply arrives, and sometimes it spins forever.

One message doesn't guarantee one prompt reply in a Claude Managed Agents session with async tools. The agent might answer before or after the open calls end. Its reply might wait until a script, which the agent starts to make tool calls, gives output. It might also never arrive as an `agent.message`, because text in a response that also starts a script or waits for one can have no such event.

Don't tie the indicator to an `agent.message`. While scripts are open, send a `user.message` that asks for a report, such as "Summarise what you've found so far." This makes a report more likely but not certain.